**Q: What is the Shippo plugin in the Claude marketplace, and what does it cover?**

Shippo is a plugin for shipping packages, listed in the Claude marketplace at claude.com/marketplace/plugins/shippo. Its listing names six capabilities:

- multi-carrier rate shopping, meaning comparing shipping prices across several carriers
- label generation
- package tracking
- address validation
- customs declarations
- batch processing from CSV files

The CSV item is the one to note if you have many shipments to handle together, since batch processing works from a CSV file. The other five cover steps in sending a parcel, from checking the address and finding a rate to producing the label and following the package afterward.